**What fields come back when I fetch a profile's Google key and bucket settings?**

The Claude API's beta endpoint `GET /v1/user_profiles/{user_profile_id}/providers/google/data_controls` (requires `google-managed-data-controls-2026-09-01` in `anthropic-beta`) returns one object for Claude on Google Cloud's Agent Platform, with six top-level fields:

- `type`: always `google_managed_data_controls`.
- `bucket_label_value`: the label value every bucket for the profile must have; it never changes.
- `cmek`: the customer-managed encryption key control.
- `storage`: the customer-owned storage control.
- `updated_at`: an RFC 3339 timestamp of when an update last changed a control or a region's status last changed.
- `user_profile_id`: the ID of the user profile these controls belong to, in the form `uprof_...`.